**When wiki pages must be split**

100 KB is the most that one file in the memory store can hold, and the limit shapes how a wiki built from many documents is laid out. As the corpus gets larger, the entity page for the main company and `escalations.md`, the file for red flags, hit that size sooner and need to be divided into linked files. This guidance comes from the knowledge-wiki quickstart, a Claude Managed Agents example in anthropics/claude-quickstarts.